`/pre-meeting`, the review-prep skill in Anthropic's Claude for Financial Advisors plugin, allows for an advisor who did not agree to save a portfolio and later wants the analytics. If that advisor then asks for them, or says yes after all, the skill treats it as agreement, because the closing chat message has already explained what the analytics need. Claude is told to save the portfolio to the analytics platform (for example BlackRock Advisor Center), run the analytics and fold them into the prep file already written.